**Q: Our organization uses CMEK and ZDR for Claude Code, and we may move to a HIPAA-ready Enterprise plan. Would any of these keep Security posture attestations off Anthropic's systems, or expire them sooner?**

None of them does either. A Security posture attestation records how your organization stands on a security control, and Anthropic stores attestations under customer-managed encryption keys (CMEK), under zero data retention (ZDR) for Claude Code, and on a HIPAA-ready Enterprise plan. The storage period for the attestation's fields and for any saved comment is not shortened by any of the three. The differences lie elsewhere: CMEK encrypts the comment with your key once that key takes effect, and a HIPAA-ready plan usually prevents comments from being saved in the first place.